**Giving every teacher in a US district access to Claude at no cost**

A US K-12 school or district that wants all of its teachers to have Claude can do so without paying, provided it is a qualifying organization. The route Anthropic announced is an Enterprise offering that costs nothing for those that qualify and is meant to reach every teacher in the school or district. A district application form is used to verify a school district. The product delivered this way is called Claude for Teachers.